A valid API key and a reachable `api.anthropic.com` are not enough to guarantee that the Claude API accepts a call from a Claude Managed Agents (beta) cloud sandbox with `limited` networking. Two conditions together bring the limited-sandbox restrictions into play: code in the sandbox is permitted to reach that host, and the code actually calls the Claude API. The permission comes from `allowed_hosts`, which Java and PHP name `allowedHosts` and which C# and Go name `AllowedHosts`.